**How do I tell a bad API key apart from a typo in the model name, or from the network being down?**

The Anthropic Python SDK raises a different typed exception for each failure, so the class tells you what happened with your Claude API call:

| Exception | Meaning |
|---|---|
| `anthropic.AuthenticationError` | Invalid API key |
| `anthropic.PermissionDeniedError` | Key lacks required permissions |
| `anthropic.NotFoundError` | Invalid model or endpoint |
| `anthropic.BadRequestError` | Bad request, with details in `e.message` |
| `anthropic.RateLimitError` | Rate limited |
| `anthropic.APIStatusError` | General API status error |
| `anthropic.APIConnectionError` | Network error |

Your three cases map to `AuthenticationError`, `NotFoundError` and `APIConnectionError`:

```python
try:
    response = client.messages.create(...)
except anthropic.AuthenticationError:
    print("Invalid API key")
except anthropic.NotFoundError:
    print("Invalid model or endpoint")
except anthropic.APIConnectionError:
    print("Network error")
```